**Q: If I ask Claude for Teachers for a math lesson and mention a TEKS code but never say where I teach, it's supposed to pick up my state from that, right?**

Yes. The math reference file of the `k12-lesson-plan-creation` skill, included with Claude for Teachers, tells Claude to scan the conversation for a state signal before asking the teacher anything. Three kinds of signal count: a state name, a phrase like "I teach in [state]", and state-specific codes such as TEKS, SOL, OAS or CA-CCSS. When one is found, Claude is told to store it as the state and pass it as the jurisdiction in the standard lookup in the Learning Commons Knowledge Graph. The default standards framework is also updated to match that state, replacing CCSS.